**Q: I'm retiring a prototype agent in Claude Managed Agents. I tried `String when = archived.archivedAt();` in Java and it won't compile. What does that method return?**

It returns an optional value, so you have to unwrap it. In the Java SDK you archive an agent in the beta Managed Agents API by passing its ID to `client.beta().agents().archive`. The object that comes back has an `archivedAt()` method, and one way to read it is `orElseThrow()`:

```java
var archived = client.beta().agents().archive(agent.id());
System.out.println("Archived at: " + archived.archivedAt().orElseThrow());
```

The only argument in that call is `agent.id()`, the ID returned when the agent was created. With `orElseThrow()`, you get the contained value if one is present and an exception if the optional is empty.